**`managedMcpServersUnreadable`**

`managedMcpServersUnreadable` is the mark that Claude Code's policy read sets when a `managed-mcp.json` is present but cannot be read whole. While it stands, the sec-default mod refuses such `user`-tier registrations at `tool.register` and never takes the file's servers for none. The only other readers of the mark are `tool.list` and `tool.offer`, so a person's plugins still load and still set what is not pinned. A server that the file names and the engine dropped with a warning is still named, and a warning about a server that loads is no failure.